Designing cards visually, testing webhooks locally and testing API calls are three jobs that come up when building a Zoom Team Chat integration, and each has a matching tool. Card design is done in the App Card Builder (`https://appssdk.zoom.us/cardbuilder/`), local webhook testing uses ngrok, and API testing uses Postman. This set of three is named by `build-zoom-team-chat-app`, the Team Chat skill of the partner-built Zoom plugin in `anthropics/knowledge-work-plugins`.